HIPAA readiness and customer-managed encryption keys (CMEK) are organization settings that block voluntary migration of personal Claude accounts. When a Claude organization has either one turned on, its members don't see the migration choices ("Bring what you can" and "Start fresh"), and the "Close your personal account" entry under Settings > Account is absent as well. Each member's personal Claude account is left exactly as it was.